`last_error`, `last_success_at` and `last_error_at` are delivery health fields of a Claude API telemetry destination, an OTLP endpoint that receives OpenTelemetry spans. Their path depends on the header `anthropic-beta: telemetry-destinations-2026-08-11`. With it, they sit directly under `delivery_health`. Once it is removed, they sit under `delivery_health.traces`:

```
delivery_health.last_error       ->  delivery_health.traces.last_error
delivery_health.last_success_at  ->  delivery_health.traces.last_success_at
delivery_health.last_error_at    ->  delivery_health.traces.last_error_at
```